Meetings about numbers at Sofia's podcast-hosting startup end with nodding and no assigned work. She wants each one to close with specific things to do.

In the review produced by the metrics-review skill, a part called Recommended Actions lists specific next steps based on the analysis. The skill comes with the Product Management plugin in Anthropic's anthropics/knowledge-work-plugins repository, and it names four types of action:

- **Investigations to run**, which dig deeper into a concerning trend.
- **Experiments to launch**, which test hypotheses about what could improve a metric.
- **Investments to make**, which double down on what is working.
- **Alerts to set**, which monitor a metric more closely.

On Sofia's team, an unexplained fall in uploads would fit an investigation, an idea for better onboarding would fit an experiment, a popular feature would fit an investment, and a number that has just begun to wobble would fit an alert.